`createRevEpsChart` and `createRevGrowthChart` are the two revenue chart helpers in the S&P Global plugin's earnings-preview-beta report template. The first draws a Chart.js combo chart with revenue as bars on the left `y` axis and diluted earnings per share (EPS) as a line on the right-hand `y1` axis. The second draws year-over-year (y/y) growth bars, green for zero or positive values and red for negative ones. It is passed only the quarters where y/y growth can be computed, the most recent 4.

```js
function createRevEpsChart(canvasId, labels, revenueData, epsData, revLabel)
function createRevGrowthChart(canvasId, labels, growthData)
```